**Q: I'm new to reviewing anthropic-cli pull requests, and this one uses a response field without checking it first. Should I leave a comment asking for a check?**

Usually not. REVIEW.md in anthropics/anthropic-cli, home of the `ant` CLI, tells reviewers not to report a missing runtime check of an API response, a missing runtime type check of input the caller's types cover, or missing client-side validation. Suggesting one as an idiom or for robustness is ruled out too. The exceptions are a value that decides a security or permission question, and a read into an error body that may not be an object where that read would otherwise throw; the fields read still pass through as-is. Reviewers also don't report what an application can do to its own process, credentials or telemetry.